Priyanka, a freelance copywriter, keeps a growing file of prompt templates. She rewrites them constantly, yet she still feels uneasy about the drafts she gets back and suspects that better wording will not fix the unease.

The Claude Academy course "AI Fluency for Creative Work" addresses an earlier step than the one she keeps adjusting. Its work sits upstream of prompting, meaning that it deals with what happens before any instruction is typed. The course holds that by the time a creator writes a prompt, the important decisions have already been made. Priyanka would therefore set her template file aside, start from no AI use, and apply the course's analytical tools to decide whether and how AI belongs in her writing practice.